**Q: My Zoom App grabs the meeting UUID once at startup and keeps it. That value should stay good after the user is sent to a breakout room, shouldn't it?**

It won't identify the new room. `meetingUUID` is unique per room and changes when a user moves to a breakout room. A Zoom App reads the current room's UUID with `const { meetingUUID } = await zoomSdk.getMeetingUUID()`, and the example in the Zoom plugin for Claude (in `anthropics/knowledge-work-plugins`) makes the call again whenever the `onBreakoutRoomChange` event fires:

```javascript
zoomSdk.addEventListener('onBreakoutRoomChange', async (event) => {
  const { meetingUUID: newUUID } = await zoomSdk.getMeetingUUID();
  await loadRoomState(newUUID);
});
```

The handler first gets the new room's UUID, renamed `newUUID`. It then re-initializes room-specific state for that room by passing the UUID to `loadRoomState`.